**Code review: a Python client for Claude in Microsoft Foundry**

The change under review adds this client, built on Anthropic's Python SDK. The description says follow-up work will add fallback handling, Signing in with Claude and user profiles.

```python
from anthropic import AnthropicFoundry
from azure.identity import DefaultAzureCredential, get_bearer_token_provider

token_provider = get_bearer_token_provider(
    DefaultAzureCredential(), "https://ai.azure.com/.default"
)
client = AnthropicFoundry(
    resource="example-resource",
    azure_ad_token_provider=token_provider,
)
message = client.messages.create(
    model="claude-opus-5-6",
    max_tokens=1024,
    messages=[{"role": "user", "content": "Hello!"}],
)
```

**Authentication: approved.** This is the token provider pattern for Microsoft Entra ID. `get_bearer_token_provider` takes a `DefaultAzureCredential()` and the string `https://ai.azure.com/.default`, and its result goes to `azure_ad_token_provider`. Swap `example-resource` for the real resource name before merging.

**Fallback plan: change it.** Do not build on the `fallbacks` parameter. Foundry has no server-side fallback, so implement the client-side fallback pattern.

**Identity plan: change it.** Foundry supports neither Signing in with Claude nor the `/v1/user_profiles` endpoints. For sign-in, create the app in an organization on the first-party Claude API, and create profiles on the Claude API as well.

**Data handling: for awareness.** The code targets Claude Opus 5.6, a Covered Model that needs 30-day retention unless a customer qualifies for zero data retention. Foundry's two requestable arrangements are Legacy zero data retention (Legacy ZDR; eligible customers, with Anthropic's approval) and HIPAA readiness (organizations handling protected health information that meet the requirements).

**Future upgrades.** To move to a newer model later, run `/claude-api migrate this project to the latest Claude Opus model` in Claude Code.